**How MCP is governed when its founding role falls vacant**

Thirty days is the time that Core Maintainers of the Model Context Protocol (MCP) have to appoint a new Lead Maintainer, by majority vote, when none is left. In the interim the project runs on a two-thirds vote of Core Maintainers. If at least one Lead Maintainer is still serving, those who remain choose the successor, using a majority vote when they number more than one. The trigger is written notice from the departing Lead or, where notice is impossible, a determination by remaining Leads or Core Maintainers that the person cannot continue. These rules make up Lead Maintainer succession.